Effort spent tuning a prompt is wasted if the Claude app later moves to a different model, because the improvements do not come along. Measurements on two model families found gains of +30 and +15 points, each limited to its own model, and in the case of one newer model no prompt could address the failure mode. An eval-driven cost-reduction search orders its steps accordingly: the model is settled first, and Step 3 is the prompt hillclimb on the frozen model.